An internal admin tool at a crop-forecasting company has a query builder for Claude token reports. Asked to add dollars, the developer starts sketching a second builder with its own rules.

One builder is enough. In the beta Usage and Cost Analytics API, `GET /v1/organizations/analytics/cost` accepts the same filters, dimensions, and time buckets as `GET /v1/organizations/analytics/usage`. A dimension is a field to break results down by, listed in `group_by[]`, which takes up to five.

The cost endpoint alone has two more, `cost_type` and `token_type`, and neither counts toward the five. In Python, a token report's grouping carries over with the extras appended:

```python
client = anthropic.Anthropic()

rows = client.beta.organization.analytics.cost.list(
    starting_at="2026-09-01T00:00:00Z",
    ending_at="2026-10-01T00:00:00Z",
    group_by=["model", "actor", "service_tier", "cost_type", "token_type"],
)
```

This request uses three of the five slots. `order_by` values differ between the endpoints, so the builder needs a separate list for each.